**Our CRM has hundreds of deal notes that nobody has time to read. Could Claude turn them into something our sales reps would actually use against competitors?**

Yes. This is a battlecard library, and Claude can build one. It reads hundreds of deal notes and surfaces the recurring themes within minutes. From there it produces a competitive dashboard that covers several competitors, each with its own battlecard. A card holds specific talk tracks, scripts for handling objections, and positioning strategies, drawn from your CRM and your competitive intelligence sources. Everything sits in one place, which makes larger patterns across competitors easier to see. Your own strategic judgment still matters, so plan to review and refine what Claude drafts.